The worklist in the `PLAN.md` template of Anthropic's single-agent-loop-kit orders the planned changes in three groups: merges first, then folds, then as-tool changes. Inside each group the highest traffic goes first, and each change takes one line:

```markdown
- [ ] 1. `<change>` · variant: · compared with: · result:
```

The order can be departed from. If the person takes the list out of order, the template says to note that in the worklist itself.